**Q: I'm working through the pK-12 trainer course and I'd love more depth on the basics of AI fluency. Where should I go for that?**

Try AI Fluency: Framework & Foundations. Participants in AI Fluency for pK-12 Train the Trainer, the Claude Academy course on leading AI fluency workshops for fellow educators, may wish to complete it when they want a deeper foundational understanding. It is an optional addition. Keep it distinct from AI Fluency for pK–12 Educators, which is the course that facilitators are recommended to finish before they lead the workshop.